**`output_format`: dict versus class, does the difference matter on upgrade?**

*Half our calls to the `anthropic` Python SDK pass a dictionary and half pass a model class. We're going from 0.x to 1.x.*

The difference decides which calls you edit. Search for `output_format` and sort the hits by the value being passed:

```python
output_format={...}   # raw dict: affected by the upgrade
output_format=Model   # helper argument: unchanged
```

Raw dicts are affected by the move to 1.x and belong on your checklist. The `output_format=Model` helper argument is unchanged, so those calls keep it exactly as written. A blanket find-and-replace on the parameter name would hit both groups, which makes it the wrong tool here. When the value arrives through a variable, trace it back to see which form it holds.